**`managed_auth_enabled` and `individual_auth_enabled`**

`managed_auth_enabled` and `individual_auth_enabled` are optional booleans (or null) on the `mcp_server_managed_auth_updated` activity in the Claude Compliance API feed (`GET /v1/compliance/activities`). Both describe an MCP server after its settings changed. The first says whether enterprise managed authorization (auto-connect) is enabled, so that members whose role permits it are authorized with an identity assertion issued on their behalf. The second says whether members may authorize the server individually, through their own sign-in and consent.

```json
{
  "type": "mcp_server_managed_auth_updated",
  "managed_auth_enabled": true,
  "individual_auth_enabled": false
}
```